**I'd like to try a plugin that only adds a few skills and a hook. Will switching it on halfway through a long Claude Code session wipe my prompt cache?**

No. What a plugin change costs in Claude Code depends on the kinds of components the plugin ships, and six kinds never invalidate the prompt cache: skills, commands, agents, hooks, monitors and themes. The prompt cache matches the start of each request, called the prefix, against content the API recently processed. Claude Code places the content of these components after your existing conversation, so that prefix stays as it was. Your next request pays for the added content and still reads everything earlier from the cache. A plugin that provides MCP servers is a different case, so check what else yours includes.